To cut spending, a web-scraping agent on Claude Fable 5.2 deletes old page dumps from its history before each request. The developer asks for a setting that lets the pruning coexist with the model's earlier reasoning.

No workaround exists. Preserved thinking on the Claude API requires everything before a `thinking` block to match what produced it, and this pruning is a tier 4 cause, labelled stop. Tier 4 covers prefix surgery to save cost (snipping, pruning old tool results, removing content after a cache breakpoint), a missing predecessor, and an unrecorded strip-and-retry. The developer has to stop doing it. The API's own threshold compaction and context editing are not affected, since they never count as edits.

One kind of removal is still right: a secret, personal data or injected text should be taken out of the history.